**How to encode manual checks as a Claude Code skill**

The Claude Code team's June 30, 2026 guidance on loops recommends writing manual checking steps into a SKILL.md file, so that Claude can check more of its own work end-to-end.

1. List the steps you follow when reviewing a result by hand.
2. Include tools or connectors that let Claude see, measure or interact with the result.
3. Make the checks quantitative where possible. According to the team, the more quantitative they are, the easier it is for Claude to self-verify.
4. State what happens when a check fails.

The team's example covers UI changes:

```
--- 
name: verify-frontend-change 
description: Verify any UI change end-to-end before declaring it done. 
--- 

# Verifying frontend changes 
Never report a UI change as complete based on a successful edit alone. Verify it the way a human reviewer would: 

1. Start the dev server and open the edited page in the browser. 

2. Interact with the change directly. For a new control (button, input, toggle): click it, confirm the expected state change, and screenshot before/after. 

3. Check the browser console: zero new errors or warnings. 

4. Use the Chrome Devtools MCP, run a performance trace and audit Core Web Vitals.

If any step fails, fix the issue and rerun from step 1 — do not hand back partially verified work.
```

A skill like this is one part of the system that, in the team's view, determines a loop's output quality. The team also advises keeping the codebase clean, because Claude follows the patterns and conventions already there, and making framework and library docs easy to reach, because they hold up-to-date best practices. When a result misses the standard, try to encode the fix so that all future iterations improve, instead of repairing only that one issue.